# Comparing the Claude Code PATH fix in PowerShell and Command Prompt

On Windows, the Claude Code native installer places `claude.exe` in `%USERPROFILE%\.local\bin`. A shell runs it by name only if that folder is in PATH, the list of directories searched for programs. PowerShell and Command Prompt (CMD) follow the same sequence with different commands.

**Is the program there?** CMD users run `dir "%USERPROFILE%\.local\bin\claude.exe"`. A listing for `claude.exe` sends them on to the PATH check, while `File Not Found` or `The system cannot find the path specified.` signals that no native install exists. PowerShell users get `True` or `False` from `Test-Path "$env:USERPROFILE\.local\bin\claude.exe"`.

**Is the folder in PATH?** In PowerShell:

```powershell
$env:PATH -split ';' | Select-String '\.local\\bin'
```

In CMD:

```batch
echo %PATH% | findstr /i "local\bin"
```

PowerShell prints a line like `C:\Users\you\.local\bin` when the folder is present. In either shell, no output means the folder has to be added to the User PATH.

**How is it added?** The two procedures differ most here. PowerShell uses two commands, the first to read the current User PATH and the second to write it back with the install folder appended:

```powershell
$currentPath = [Environment]::GetEnvironmentVariable('PATH', 'User')
[Environment]::SetEnvironmentVariable('PATH', ("$currentPath;$env:USERPROFILE\.local\bin" -replace ';+', ';').TrimStart(';'), 'User')
```

The CMD procedure goes through System Settings: open Environment Variables and add `%USERPROFILE%\.local\bin` to the User PATH variable.

**How is it confirmed?** Both routes need a terminal restart, followed by `claude --version`.